The reference custom tool loop for Claude Managed Agents in Python can restart because it keeps call state from the session's events, and restarting has a consequence for tool design. A tool that was running when the process died runs again. Developers should make their custom tools, the ones that their own `call_tool` function executes, safe to repeat.